Suppose an agent must edit a codebase and hand back the result, with self-hosted Claude Managed Agents deployed on Docker Compose or Kubernetes. The code arrives when you attach its Git repository to the session, and the changes leave when the agent runs `git push` or uploads the files. For attaching files to the session and downloading what it outputs, there is a second option on those platforms, the Files API.